`tools`, `mcp_servers`, and `skills` are the array fields of an agent in Claude Managed Agents (beta). In an update, the array sent for any of them fully replaces the stored array. Passing an empty array or null clears the field entirely. This Python call removes all of the agent's tools, using `None` for null:

```python
client.beta.agents.update(
    agent.id,
    tools=None,
)
```